An app does not have to choose between letting the Zoom SDK draw the meeting and receiving raw frames, because on Windows the two can operate at the same time. After Custom UI mode is enabled at initialization with `ENABLE_CUSTOMIZED_UI_FLAG`, the main meeting view goes to an `ICustomizedVideoContainer`, which the SDK renders. For particular participants, `createRenderer()` plus `subscribe()` deliver raw data as well. The Meeting SDK (Windows) skill of the partner-built Zoom plugin calls this combined setup of the Zoom Meeting SDK the hybrid approach.